**Calling a toolset after `close`**

A call made once a toolset has been closed with `close` doesn't produce an error result for Claude. The run stops, and an exception passes uncaught through the tool runner or `tool_result` (`toolResult` in TypeScript) to your calling code. A configuration error has the same effect, as does misusing the SDK during a call or raising anything from `_browser_state` (`browserState`). For all four cases, the beta toolsets in Anthropic's Python and TypeScript SDKs raise `ToolsetUsageError`.